**Q: I'm about to allow Code sessions over SSH from Claude Desktop, using Claude Models on Google Cloud (Anthropic managed). Who on the remote machine can reach our Google credentials?**

The SSH user and any root user can. Unless a launcher on the host starts the session, Claude Desktop passes the host either the helper script's token or the token from in-app Google sign-in with the default scopes, and those users can get it. They can also read a credentials file or gcloud sign-in on the host. Commands, hooks, and local MCP servers there may be able to use the file too.

A service account key is a long-lived secret, so put the file only on hosts you trust, readable only by the SSH user. List only trusted hosts in the `sshHostAllowlist` setting.